Sending an undocumented parameter from the Anthropic Python SDK is possible, with one security caution. If the extra parameter shares its name with a documented one, the extra value wins, so untrusted input should never be passed this way. Three request options do the job: `extra_headers` for headers, `extra_query` for the query, and `extra_body` for the body. The name `my_param` below is only a placeholder.

```python
from anthropic import Anthropic

client = Anthropic()

message = client.messages.create(
    model="claude-opus-5-6",
    max_tokens=1024,
    messages=[{"role": "user", "content": "Hello"}],
    extra_query={"my_param": True},
)
```